**Changing how a vault credential authenticates to its token endpoint**

Terraform replaces an OAuth vault credential when you configure or remove `client_secret_basic`, configure or remove `client_secret_post`, or change `none`. In each case the `anthropic_beta_vault_credential` resource is destroyed and re-created. These are the three optional nested blocks that the Anthropic Terraform provider offers for authentication during token refresh, and they sit in `auth.mcp_oauth.refresh.token_endpoint_auth`.

```terraform
token_endpoint_auth = {
  # Removing this block destroys and re-creates the resource.
  client_secret_post = {
    client_secret_wo         = "example_client_secret"
    client_secret_wo_version = 1
  }
}
```